Adding emergency service locations to Zoom Phone in a batch calls for a different granular OAuth scope than adding just one. The single-location endpoint is listed with `phone:write:emergency_location:admin` or `phone:write:emergency_location:master`, and neither of those is listed for the batch endpoint. In the `oauth` skill of the partner-built Zoom plugin for Claude (anthropics/knowledge-work-plugins), "Batch add emergency service locations" has its own pair: `phone:write:batch_emergency_locations:admin` and `phone:write:batch_emergency_locations:master`.